**I pictured the Claude Managed Agents stream as read-only output, like tailing a log. Is that right?**

That covers only half of it. The conversation in a Claude Managed Agents session is an event stream that flows in and out. The session produces events that you read, such as `session.error` when something goes wrong. Your client also sends events in, such as `user.message` to give the agent input or `user.tool_confirmation` to unblock it.

The session, managed at `/v1/sessions`, is a stateful interaction with an agent, not a single request followed by a single reply. An incoming event moves an `idle` agent to `running`, and the agent returns to `idle` when it is done, awaiting further input.